Deciding on a request usually means reading the conversation and knowing which model is involved. The conversation, up to the current model call, is the `messages` array. The public model identifier is `model`, which can be null, so code that reads it needs to allow for that. Around them sit `type`, `request_id`, `tenant_id`, `actor`, `source`, `session_id`, and `metadata`. The JSON object holding all of these is the prompt frame, which Inference hooks send to a Claude Enterprise organization's AI security server before inference; no other organizations have the feature.